**Syntax for per-tool settings in `agent_toolset_20260401`?** *One big map, or a list?*

It's a list. In an `anthropic_beta_agent` resource of the Anthropic Terraform provider (beta), `configs` takes a separate object for each built-in tool that you configure, and the tool's name is the key:

```hcl
tools = [
  {
    agent_toolset_20260401 = {
      configs = [
        { web_search = { enabled = false } },
        { web_fetch = { enabled = false } },
      ]
    }
  },
]
```

Those entries come from the Claude Managed Agents quickstart, which has a reason for disabling these particular tools. Its environment uses limited networking and sets no `allowed_hosts`. That restriction extends to web search and web fetch, so searches would come back without results and fetches without pages.